**Decision guide: the CA list on an MCP tunnel's page doesn't match your fingerprints**

For an MCP tunnel in Claude Enterprise, a periodic audit compares the certificate authority (CA) fingerprints printed from each install with **Certificates** on the tunnel's page. When the page shows a CA that is missing from your printed list, take these questions in order.

**1. Was every install included?**
Stopped installs belong in the list, along with installs that share a cluster or host. If one was skipped, print its fingerprint and compare again.

**2. Was each fingerprint read from the right install?**
On Helm, that means the install's own name and cluster context. On Docker Compose, it means the install's own deployment directory. An added host uses its first host's CA, so it doesn't explain an extra entry.

**3. Can anyone account for the CA?**
If nobody can, involve an Owner and follow "Revoke an unused certificate". The procedure begins by ruling out an old CA that an install is still serving.

**4. Is the CA still unexplained after that check?**
If so, respond as you would to a compromised MCP tunnel. This applies even when the Owner has already revoked the CA.

One shortcut fails at every step. Revoking the token that added the CA doesn't withdraw trust from it; the CA is trusted until an Owner revokes the CA itself.